The Edit button on your most recent message was added for third-party (3P) deployments of Claude Desktop in v1.46388.1, released 2026-09-04. It appeared in both Cowork and Chat sessions and let you revise that message and resend it. The same release fixed "Restart conversation from here", which had been doing nothing in Chat sessions.